The operator agent and the analyst agent are the two Claude-powered agents that Qonto built into its app. Qonto's AI Lab had two goals for users, and each goal became an agent. According to Anthropic's case study, the operator saves users time on admin and finance tasks. The analyst turns their Qonto data into insight by answering questions about past and present transactions.